**A 30-minute cutoff lifted in Claude Code 2.1.352**

Thirty minutes used to be the point at which one kind of subscription stopped in Remote Control, VS Code and Claude Desktop sessions. Claude Code 2.1.352 did away with that cutoff for those three session types. The subscriptions in question are those to events from MCP servers.